**Which Zoom Phone subsetting is user-focused**

When changing call handling in Zoom Phone, a developer builds small patch payloads by subsetting, meaning by named part of the settings, so the names matter. The one described as user-focused is `call_forwarding`. Beside it stand three other common names: `custom_hours`, `holiday` and `call_handling`. All four appear under "Common subsettings" in `call-handling-patterns.md`, part of the phone skill in the partner-built Zoom Plugin for Claude.